Three teams at a small software company complain about slow Claude requests. One resends the same codebase with every question, one has a long instruction set at the top of each request, and one runs chats that grow turn by turn. Their platform engineer, Kwame, wants a single fix.

Prompt caching through the Claude API covers all three. It stores context within a prompt and reuses it, and the Claude Cookbook tutorial of August 14, 2024 names these cases as the ones where it is especially valuable: large documents or codebases that remain constant across multiple queries, system prompts with detailed instructions, and multi-turn conversations. Kwame has each team add `"cache_control": {"type": "ephemeral"}` to a text block: the code, the system prompt, or the latest user turn. He warns them that the first call only creates the cache entry and the speedup comes on later calls.